Month-end close is approaching at a publishing house, and Hannah in accounts has to show what the company spent on Claude each day, in dollars, so she can match it against her ledger. She asks a developer where those figures live.

He points her to Get Cost Report in the Claude API. The endpoint returns a report of an organization's Claude API costs in USD, aggregated into daily buckets, so each bucket holds the total for one day.

```
GET /v1/organizations/cost_report
```

He passes along two details. The Claude API beta reference marks Get Cost Report as [Legacy]. Its path is also easy to confuse with `/v1/organizations/analytics/cost_report`, a separate [Legacy] endpoint named Get Cost Over Time. The report described as having daily buckets of Claude API costs sits directly under `/v1/organizations/`, with no `analytics` segment in the path.